# Tutorial: write the function that runs one turn of computer actions

With `computer_toolset_20260801` on the Claude API, the application carries out each action that Claude requests. This tutorial builds the Python function for a single turn, treating response blocks as dictionaries.

**Select the blocks.** A response can hold several `tool_use` blocks, and all of them need handling. A computer action has `"toolset_name": "computer"`, and its `name` is the member tool, for example `left_click`. The earlier `computer_20251124` tool used `"name": "computer"` with the action in `input.action`. That field is gone, while the rest of `input`, such as `coordinate`, is unchanged.

**Guard, run, wait, record.** Check each action for safety and validity first. Pause afterwards so the interface can update, and log the action type, parameters and result.

**Halt on failure.** Actions run in order. After the first failure, the remaining ones are skipped and answered with fixed text.

```python
import logging
import time

HALT = "Not executed: an earlier computer action in this turn failed."


def run_turn(blocks):
    answers, failed = [], False
    for block in blocks:
        if block["type"] != "tool_use" or block.get("toolset_name") != "computer":
            continue  # other tools are handled elsewhere
        action, params = block["name"], block["input"]
        if failed:
            result = HALT
        else:
            ok, result = validate_action(action, params)
            if ok:
                ok, result = run_member(action, params)
                time.sleep(0.5)  # Allow UI to update
            failed = not ok
        logging.info(f"Action: {action}, Params: {params}, Result: {result}")
        answers.append((block, result))
    return answers
```

`run_member` and `validate_action` are application code. The validator returns `False, "Coordinates out of bounds"` when a `left_click` coordinate fails `0 <= x < display_width and 0 <= y < display_height`, and `True, None` otherwise. A loop that is not ready for multi-action turns can limit Claude to one action per turn through the tool parameters.